Inline agents in Claude Managed Agents (beta) carry no `id` and no `version`. An inline agent is one that a workflow defines itself, where a workflow is a program the session's agent writes to run many agents. On the session thread where such an agent works, the `agent` field (`Agent` in C# and Go) has `type` `inline`. A listed agent appears differently: if it came from the `predefined_agents` list of `workflows` in the `multiagent` block, the field holds that agent's `id` and `version`. The thread of a subagent you listed shows both values too.